Where developers already use the AWS CLI, Claude Desktop on 3P (third-party inference) can reach Amazon Bedrock through a named profile such as `claude-desktop`. That name and the AWS region are the values the administrator enters in the **Bedrock credentials** card. If the AWS files live in `~/.aws`, the config directory field stays empty; another location has to be entered there. The CLI path, base URL and service tier can be omitted. The **Credential kind** to select for this is **Cloud vendor profile**.